The Anthropic account team is the point of contact for getting access to self-hosted Claude Managed Agents. You request access by contacting that team. If you belong to a Claude Console organization that has already been granted access, you can instead sign in to the Claude Console at https://platform.claude.com and switch to that organization.